**Python tool that calls an HTTP API: how should it report failures?**

*My Claude Agent SDK `@tool` fetches JSON with `httpx`. I want bad status codes and network failures both reported sensibly. What's a good shape?*

Handle the two cases separately. Check for a non-200 status and return an error result naming the code and reason. Then put the whole call in `try/except`, which covers network errors and invalid JSON.

```python
@tool("fetch_data", "Fetch data from an API", {"endpoint": str})
async def fetch_data(args):
    try:
        async with httpx.AsyncClient() as client:
            response = await client.get(args["endpoint"])
            if response.status_code != 200:
                return {
                    "content": [{"type": "text", "text": f"API error: {response.status_code} {response.reason_phrase}"}],
                    "is_error": True,
                }
            data = response.json()
            return {"content": [{"type": "text", "text": json.dumps(data, indent=2)}]}
    except Exception as e:
        return {
            "content": [{"type": "text", "text": f"Failed to fetch data: {str(e)}"}],
            "is_error": True,
        }
```

Both failure paths set `"is_error": True`, so Claude gets a described failure instead of a bare exception string.